**Q: How does the Zoom plugin's sample server check the signature on a Zoom webhook call?**

It recomputes the signature and compares. The chaining example in the partner-built Zoom plugin, in Anthropic's knowledge-work-plugins repository, builds the message `v0:{x-zm-request-timestamp}:{raw body}` from a request header and the unparsed body. It takes the HMAC-SHA256 hex digest of that message, keyed with `ZOOM_WEBHOOK_SECRET`, and puts `v0=` in front. The result must equal the `x-zm-signature` header.

```js
function verifySignature(req) {
  const ts = req.headers['x-zm-request-timestamp'];
  const sig = req.headers['x-zm-signature'];
  const msg = `v0:${ts}:${req.rawBody || ''}`;
  const expected = `v0=${crypto.createHmac('sha256', process.env.ZOOM_WEBHOOK_SECRET).update(msg).digest('hex')}`;
  return sig === expected;
}
```

On a mismatch, the `/webhooks/zoom` handler responds with status 401 and the text `invalid_signature`.